Claude Fable 5.2, when it acts as the executor with the advisor tool, takes only two model IDs as its advisor: `claude-fable-5-2` and `claude-mythos-5-2`. No other model is accepted in that role. This limit counts among the breaking changes from Claude Fable 5.1. Since Claude Mythos 5.2 is open only to organizations verified through Anthropic's verification programs, other organizations are left with `claude-fable-5-2`.